**Calling Update Project Tags with curl**

Update Project Tags, a beta method of Claude's Admin API for eligible Claude Enterprise organizations, can be called with curl. The request puts the project ID in the URL, sends the version and beta headers, and authenticates with an organization-level Admin API key that has the `write:project_tags` scope. This call sets the tag key `foo` to `x`:

```bash
curl https://api.anthropic.com/v1/organizations/apps/projects/$CLAUDE_PROJECT_ID/tags \
    -H 'Content-Type: application/json' \
    -H 'anthropic-version: 2026-10-21' \
    -H 'anthropic-beta: ce-project-tags-2026-10-09' \
    -H "Authorization: Bearer $ANTHROPIC_API_KEY" \
    -d '{
          "tags": {
            "foo": "x"
          }
        }'
```